Years of habit led the developer of a wine-shop catalog to start Claude's reply for it, placing an opening curly brace as the first character so that tasting notes would continue as JSON. Now the developer is adding a schema and wonders whether to keep the brace as a backup.

It has to go. Writing the start of the response is called message prefilling, and on the Claude API it is incompatible with JSON outputs (`output_config.format`). The schema takes over the job. With the Ruby SDK, the request holds only the user message:

```ruby
client = Anthropic::Client.new

class Wine < Anthropic::BaseModel
  required :grape, String
  required :region, String
end

message = client.messages.create(
  model: Anthropic::Model::CLAUDE_OPUS_5_6,
  max_tokens: 1024,
  messages: [{ role: "user", content: "Extract the details: a Malbec from Mendoza." }],
  output_config: { format: Wine }
)

puts message.parsed_output
```

The SDK derives the JSON schema from `Wine` and returns a typed object in `parsed_output`.